**Legacy ZDR org here. Claude Console wants me to accept data retention terms while I attach a Cloud KMS key. Did I take a wrong turn?**

You're on the right path. In a Claude Platform organization with legacy zero data retention (Legacy ZDR), attaching a customer-managed encryption key (CMEK) to a workspace has two additional actions.

First, after selecting the workspace on the Data retention page, select **Standard data retention**. The **Encryption key** setting appears only once you do. Second, after you pick the key and click **Save**, click **Accept** on the data retention terms.

This fits a CMEK prerequisite on Claude Platform: the workspace has to be one that retains data. Attaching still can't be undone, so be sure of the workspace and key.